On Monday, a monitoring job at a translation agency notices that a Claude setting differs from Friday's value. The developer wants to know who changed it, and tries asking the same endpoint for last week's state.

The Compliance API's effective organization settings endpoint, `GET /v1/compliance/organizations/{org_uuid}/settings`, can't supply that. Its response shows the state at the moment of the read, and no snapshots are taken. It answers the question of what is enforced right now.

History lives in the Activity Feed, the Compliance API's feed of events. Changes to most of these settings, though not all, surface there, which makes it the place to audit who changed what and when. The developer keeps the settings call for detecting the current resolved value, and turns to the Activity Feed to look for the event behind a difference.